A calendar's default time zone shows where the account was set up, which may differ from where the business operates, so it is never a safe basis for guessing the owner's zone. Claude is instead meant to ask when the zone is unknown, settle it a single time and keep it in memory. This instruction belongs to `shared/chain-seams.md` in Anthropic's Small Business plugin.